Step 1 of the morning-note skill in anthropics/financial-services is called Overnight Developments. It tells Claude to scan the coverage universe, the set of companies the analyst follows, in three categories: Earnings & Guidance, News & Events, and Market Context. Under Earnings & Guidance, Claude checks whether any coverage companies are reporting overnight or pre-market, looks for earnings surprises (a beat or miss on revenue, earnings per share (EPS) and key metrics), and notes guidance changes, whether raised, lowered or maintained.